**Does the global endpoint exempt my Rust client from the older version header?**

*My understanding is that the `anthropic-version` override only matters for regional IDs and that `global.` IDs run on the newest API. Right?*

No. The model's number decides it, and the routing prefix plays no part. Whenever the Anthropic Rust SDK calls a Claude model numbered 4.6 or lower on Amazon Bedrock, the client needs the earlier API version header, for `global.anthropic.claude-opus-4-6-v1` just as for `us.anthropic.claude-opus-4-6-v1`:

```rust
let client = bedrock::ClientBuilder::from_env()
    .region("us-west-2")
    .default_header("anthropic-version", "bedrock-2023-05-31")
    .build()?;
```

The latest SDK sends API version `2026-10-21` by default, including through Bedrock. Models numbered 4.6 or lower don't support that version on the `bedrock-runtime` endpoint, and requests that send it can return a 400 error.